**Self-test: four questions on running a hill-climbing round**

The setting for all four questions is `/claude-api hillclimb`, a loop that edits a Claude-powered app, re-runs a fixed eval and stores round N's files in a folder `vN/`.

**1. The approved plan says 80 cases. A dry run resolves 74. May the pass start with a warning in the log?**
No. Before the pass, the runner prints what it actually resolved (case count × reps × model × estimated cost) so that it can be compared with the plan. A different case count is a stop.

**2. A pass has finished, but `trajectory/scores.tsv` has not changed. Is the runner broken?**
Not on that evidence. The runner does not write that file. The report builder, in either its full or its lite form, regenerates it from the round's result files in `vN/`.

**3. The loop has been editing a temporary copy of the system prompt under `.claude/hillclimb/`. Which path belongs in `vN/change.patch`?**
The original file's path in the developer's repo. Each hunk should read as an edit that applies directly there, so the original is what gets diffed. If the artifact is brand new and has no prior version, the diff is taken against `/dev/null`.

**4. The runner uses maximum concurrency and retries failures immediately. Another team shares the quota. What can go wrong?**
That is a hot retry loop, meaning retries with no jittered backoff. In a shared-quota environment it turns the other team's traffic burst into zero scores in your results.